The operator at an online ticket marketplace hands the identity administrator a fresh key set file and says an old key has been dropped. The administrator pastes it into one screen and considers the job finished.

A Keycloak realm that accepts workload authorization grants from a self-hosted Claude Managed Agents deployment stores the deployment's key set in two places, and both must be replaced at once when a new set arrives:

1. In the **JWT Authorization Grant** identity provider, where **Use JWKS URL** is off, paste the set into **Validating public key**.
2. On the **Keys** tab of the deployment's client, import it as a **JSON Web Key Set**.

One more action follows. Open the **Settings** tab of the deployment's client and click **Save**. Without that click, a removed key can keep working.